**Q: Labels are harmless metadata, so I was going to let my Claude Approvals classifier apply them. We use `safe-to-test` to kick off CI. Any catch?**

A serious one: don't grant `labels` where a label gates a merge, a deploy, or a workflow. A label that a run adds is a real label, and anything that reads labels can act on it. Once a maintainer vouches for a fork's commit, the pull request's text could steer a run into adding `safe-to-test` and starting a workflow with your secrets.

Where labels gate nothing, the `labels` entry under `tools` in `def.yml` lets a run add labels that the repository already has and remove the ones it added. The limit is 8 labels, and none can have a name starting with `approvals:` or `claude-`. Claude Approvals is in public beta for Team and Enterprise plans.